**Q: I'm new to this. Does the Automox plugin for Claude include any ready-made workflows, and what are they called?**

It does. The official Automox MCP server, which is listed in the Claude marketplace and packaged as a Claude Desktop Extension, includes 6 workflow prompts. Their exact names are:

```
audit_policy
investigate_device
onboard_group
patch_tuesday
security_posture
triage_failure
```

These prompts are one of three kinds of things that the server exposes to Claude, alongside 133 MCP tools and 14 MCP resources. Two of the names echo tasks that the listing advertises for the server, namely preparing for Patch Tuesday and checking posture.